**How do I send my SSO token, and how can I tell the server used it?**

*We just configured OIDC on our self-hosted Claude Managed Agents server. Is there a special set of endpoints for tokens?*

No separate routes are involved. Any route that accepts the server API key, the server's default shared key, also takes a token from your OpenID Connect (OIDC) provider in this header:

```
Authorization: Bearer <token>
```

To confirm that the token was what authenticated the call, read the server log. Each request authenticated by a token is logged with `auth=oidc`, the `name` you gave the issuer in its `auth.issuers` entry, and the caller's subject, which appears as `sub=`. Seeing those three on your test request shows that sign-in works.